A sales representative asks the Claude app on his iPhone to write a follow-up email after a client lunch. The preview looks right, but once the draft opens in his mail app the layout is not quite what he saw. He starts going back to the chat to request the whole email again.

That isn't necessary. When Claude for iOS passes content to another app, iOS mobile apps may format it slightly differently than Claude does. He can always edit the content in the destination app, meaning the app where the draft lands, before sending or saving. He tidies the email there and sends it.

His coworker's phone behaves a little differently with the same request, which can also be expected, since some features may vary based on the iOS version. The integration with iOS apps is supported on all Claude plans.